**Q: Is Claude Managed Agents GA yet? Which platforms have it, and is there a header?**

It's still in beta, and its beta header is `managed-agents-2026-04-01`. Claude Managed Agents is offered on four platforms, with beta status on every one of them:

- the Claude API
- Amazon Bedrock
- Claude Platform on AWS
- Claude Models on Google Cloud (Anthropic managed)

Amazon Bedrock needs extra care, because some of the behavior around defining agents (the reusable, versioned configurations that sessions run from) works differently there. Anthropic covers those differences in a separate guide called Claude Managed Agents for Amazon Bedrock. In the Python SDK, the beta status also shows in the call path: agents are created through `client.beta.agents.create`.